Access to self-hosted Claude Managed Agents goes through the Anthropic account team, which is where an organization sends its request. Some developers already belong to a Claude Console organization that has been granted access. They don't need a new request to see the gated documentation: they sign in to the Claude Console at https://platform.claude.com, switch to the organization that has access, and reload the page they were reading.